Telling a real threat apart from a false positive or benign activity in a Claude Enterprise conversation is easier when the intent behind it is known. Extracting that intent is the approach of Dash Security, which connects through the Claude Compliance API. It monitors conversations and enforces policy in real time, looking for prompt injection, risky behavior, and exposure of sensitive data.